**Q: Which node types and text styles can go in a Jira description or comment?**

Jira Cloud's v3 API stores both in Atlassian Document Format (ADF), a JSON tree of block nodes and inline marks. The jira-api skill in Anthropic's claude-tag-plugins repository names these common block nodes: `paragraph`, `heading`, `bulletList`, `orderedList`, `listItem`, `codeBlock`, `blockquote`, `rule`, `table`/`tableRow`/`tableCell`, `mediaSingle` and `panel`.

Some take attributes. A `heading` has attrs `{level:1..6}`. A `panel` has a `panelType` of `info`, `note`, `warning`, `error` or `success`. A `codeBlock` can carry a language:

```json
{"type": "codeBlock", "attrs": {"language": "python"}, "content": [{"type": "text", "text": "print(1)"}]}
```

Inline marks style a text node. They are `strong`, `em`, `code`, `strike`, `underline`, `link` and `textColor`.